**Q: How should I work with outside counsel on a new country under the international-expansion skill? Can I just email questions as they come up?**

The international-expansion skill in Anthropic's employment-legal plugin says not to ask piecemeal. The briefing request it drafts in Step 4 is the agenda for the outside-counsel engagement, and it should be sent at the start.

Outside counsel is marked "required — do not skip," and it has three jobs. It researches and advises on the local employment framework for the role and headcount in question. It reviews or drafts the local employment agreement. It also flags any structural issues with the proposed arrangement.